Binder Gauntlet is a skill in Anthropic's `anthropics/life-sciences` marketplace for Claude Code, used to design and check de novo miniprotein binders. Its Route A runs Claude Code on a GPU machine that the user controls. The first step of that route, install and select, takes about 5 minutes and consists of four commands entered in Claude Code on the GPU machine:

```
/plugin marketplace add anthropics/life-sciences
/plugin install binder-gauntlet@life-sciences
/status
/model <program model id>
```

The `/status` output is read to confirm that the organisation is correct.